A platform engineer at an asset manager hears that the analysts already check investor statements with a plugin in Cowork. He has been asked to run the same check from the firm's own workflow engine and wonders whether he must rebuild it.

He does not need to. In the repository anthropics/financial-services, the `statement-auditor` directory under `managed-agent-cookbooks` is the Managed Agent cookbook for `POST /v1/agents`, and it shares the same source as the `statement-auditor` Cowork plugin. The repository ships every agent two ways: as a plugin that analysts install, and as a Claude Managed Agent template that a platform team deploys. Each cookbook directory is a deploy manifest that references the canonical system prompt and skills from the matching plugin, so there is one source of truth for both.